Amara, a recruiter, is building a Claude Cowork plugin with a skill for drafting job posts and an agent, a subagent for autonomous multi-step tasks, that reviews batches of them. She has to write a short description for each one and has so far typed only "helps with hiring."

The best practices in the create-cowork-plugin skill, from Anthropic's knowledge-work-plugins repository on GitHub, ask for clear trigger phrases. A skill description should include the specific phrases users would say, so Amara would list wording such as "write a job post." An agent description should include `<example>` blocks, which show the conditions that trigger the agent.

The create-cowork-plugin skill does this in its own description, which reads in part: "Use when users want to create a plugin, build a plugin, make a new plugin, develop a plugin, scaffold a plugin".